A summary of an uploaded PDF comes from pairing the document with an instruction in a single user turn. The list below puts the Claude Files API reference first, using the `ID` of the `FileMetadata` (`meta`) from an unexpired upload, and the prompt second. The example uses `claude-opus-5-6` and Anthropic C# SDK 12.41.0 or later, with no beta header.

```csharp
var content = new List<ContentBlockParam>
{
    new DocumentBlockParam { Source = new FileDocumentSource { FileID = meta.ID } },
    new TextBlockParam { Text = "Summarize this document." },
};

var message = await client.Messages.Create(new MessageCreateParams
{
    Model = "claude-opus-5-6",
    MaxTokens = 1024,
    Messages = [ new UserMessageParam { Content = content } ],
});
```

The method that sends the request is `client.Messages.Create`.